"Ops responder with approval" is an archetype, or starter agent pattern, in the examples bank of Anthropic's launch-your-agent skill for Claude Managed Agents. It comes from the `sre_incident_responder` cookbook. In its v0, the first version a founder builds, the agent receives an alert or event, investigates, drafts the fix or pull request, and then stops to wait for human approval. The suggested next directions are wiring it to the founder's alerting webhook, adding custom tools into their backend, and putting in `always_ask` gates.